Seeing **Workspace settings updated.** in the Claude Console marks the end of attaching a key to a workspace on Claude Platform on AWS. The message follows a click on **Confirm**, which comes after ticking a checkbox saying you have read the documentation for CMEK (customer-managed encryption keys). Before that, you select the key and click **Save**. All of it happens on the Data retention page, with the workspace chosen in the top dropdown, under the heading **Encryption key**.